Get chat messages is the companion to List chats in the Claude Compliance API, which serves Claude Enterprise organizations. List chats returns metadata only. Get chat messages takes one chat ID and returns that metadata again, along with a `chat_messages` array sorted by `created_at`. With no `limit` parameter, the response holds the full message set. The call needs a Compliance Access Key with the `read:compliance_user_data` scope, and an Admin API key gets 403 Forbidden.

```bash
curl --fail-with-body -sS \
  "https://api.anthropic.com/v1/compliance/apps/chats/claude_chat_01H5CWunD7RpVJ5bHa8RCkja/messages" \
  -H "x-api-key: $ANTHROPIC_COMPLIANCE_ACCESS_KEY" \
  -H "anthropic-version: 2026-10-21"
```